Office managers who order lunch from a corporate catering company say that support is "slow." The developer of its Claude API ticket router logs a single duration per ticket and cannot tell whether tickets wait for an owner or drag on after they get one.

Ticket routing has two time-based metrics that separate these cases. Time-to-assignment tracks how quickly a ticket is assigned after submission. Best-in-class systems often average under 5 minutes, and many aim for near-instantaneous routing, which is possible with large language model (LLM) implementations. Average handling time covers how long a ticket takes to resolve from start to finish, and efficient routing can reduce it significantly. Many organizations aim for under 24 hours on non-critical issues, though benchmarks vary widely by industry and complexity. Recording timestamps for assignment and for resolution gives the developer both numbers.